**Q: When did Anthropic first put out a legal plugin for Claude, and why are there several now?**

Anthropic launched its initial legal plugin in early 2026. A plugin is an installable package that bundles skills, subagents and connectors for a practice area.

The later legal plugins expand beyond that first one and are aligned to more specific practice areas. Anthropic's guide to Claude for the legal industry explains the move by noting that lawyers have different areas of expertise and focus. Its list of plugins designed for legal professionals includes Commercial Legal, Corporate Legal, Employment Legal, Privacy Legal and IP Legal, among others.